**Is it a bug that my coding agent now rechecks its own work before finishing? I never asked for that, and Claude Sonnet 4.6 did it far less on the same prompt. I'm on Claude Sonnet 5.**

No, that is expected. By default, Claude Sonnet 5 is more agentic than Claude Sonnet 4.6. The difference shows up in two ways. The newer model is quicker to call the tools you give it, and it more readily runs self-verification loops, in which it goes back and checks what it produced.

One condition affects the tool side of this. Adaptive thinking is on by default for Claude Sonnet 5, and when you disable thinking, the model becomes less likely to reach for tools or to consider searching.